**Claude API version `2026-10-21` and removed parameters**

API version `2026-10-21` of the Claude API removes three request parameters: `temperature`, `top_p` and `top_k`. A request made under this version that includes any one of them returns a 400 error. Removal through an API version applies to every model, so choosing a different Claude model does not bring the parameters back under `2026-10-21`. Anthropic's recommendation is to leave them out and guide the model through prompting.